`tool_use_id` on a server tool's result block links that result to its call in the Claude Messages API. After web search runs, for instance, the `web_search_tool_result` block's `tool_use_id` holds the `id` of the call. In a `tool_use` response, a `server_tool_use` or `mcp_tool_use` block that lacks such a result block is still waiting, and no other marker in the response identifies it. With programmatic tool calling, the same shape instead means code in the `code_execution` tool has started and is paused for your results.